**Starting a run without a loop of your own**

History stored on the server and built-in tools run in a sandbox are what a session gives you in Claude Managed Agents (beta), replacing hand-written loop code. Over HTTP you create one with `POST /v1/sessions`; from the CLI, with `ant beta:sessions create`. The SDK calls are:

- PHP: `$client->beta->sessions->create()`
- Java and Rust: `client.beta().sessions().create()`
- C#: `client.Beta.Sessions.Create()`
- Go, where the method is `New`: `client.Beta.Sessions.New()`
- Python: `client.beta.sessions.create()`